**`400` errors that name a new field**

A `400` error that names a new field is something an administrator should look for when testing a new Claude Code release against an LLM gateway, the organization's service that forwards Claude Code requests to a model provider. New releases add `anthropic-beta` values and request body fields, and a gateway that hasn't kept up shows `400` responses in its log after developers update. The corresponding action is to forward `anthropic-*` headers and request bodies verbatim, and to run the test before the release reaches developers.